Cookies, API keys in headers, and query-string tokens that a Claude Code session sends can reach Anthropic when the session's requests pass through one particular component of a self-hosted environment, because that component reports request details to Anthropic. Its job is to attach saved credentials, taken from the organization's Claude Tag bundles, to outgoing session requests, and it runs inside the organization's network. That component is the self-hosted Agent Proxy, currently a public beta that requires Claude Tag. Self-hosted environments, which run cloud sessions on infrastructure the organization operates, are themselves a default-off public beta for Team and Enterprise plans.